**New to tool use here. In the Cookbook's tool evaluation notebook, how does the code know when to keep calling Claude and when to stop?**

It watches `stop_reason`. In the Claude Cookbook "Tool evaluation" notebook (Python SDK, September 10, 2025, model `claude-sonnet-4-6`), the function `agent_loop(prompt, tools)` starts with the prompt as a user message, calls the API and appends the reply:

```python
response = client.messages.create(
    model=model,
    max_tokens=4096,
    system=EVALUATION_PROMPT,
    messages=messages,
    tools=tools,
)
messages.append({"role": "assistant", "content": response.content})
```

Here `EVALUATION_PROMPT` is the notebook's system prompt and `tools` is the list of tool definitions. The function then enters `while response.stop_reason == "tool_use":`. Each pass runs the requested tool, appends its result to `messages`, repeats the same API call and appends the new assistant reply. The loop ends once the stop reason is anything other than `"tool_use"`.